**Q: Our deal team already has Claude hooked up to S&P Global and Daloopa. Isn't Claude for Financial Services just the same data hookups under a different name?**

No, it covers more than that. Linking Claude to financial data tools through connectors, which give Claude access to providers such as S&P Global and Daloopa, is one capability. Claude for Financial Services is an offering that builds on that capability and adds expanded services. Beyond the data connections, it brings specialized Skills for institutional-grade analysis and frameworks, along with expert support for implementation. So a team that can already pull comparables and company financials through connectors would look at Claude for Financial Services for those additional pieces.